**Trusted and Custom network levels in Claude Code cloud environments**

**Trusted** and **Custom** are network levels that a Claude Code cloud environment may have been saved with. Such an environment keeps reaching the same hosts but opens under one of the three levels the **Network access** field offers. **Trusted** opens as **Limited** with **Allow package managers** checked. **Custom** opens as **Limited**, with the **Allowed domains** list and the **Allow package managers** checkbox as you set them. A **Custom** list that contained a bare `*` opens as **Full**.